Several Zoom Rivet modules running together can collide, and the causes to check are duplicate ports and shared env keys mapped incorrectly. Trouble in a Lambda flow has different suspects: the receiver type may not match, or `webhooksSecretToken`, used for webhook verification, may be absent. Both diagnoses for `@zoom/rivet` appear in the decision tree of the Rivet SDK 5-Minute Preflight Runbook, included with the partner-built Zoom plugin in Anthropic's `anthropics/knowledge-work-plugins` repository.